Two questions come up as a solar installer's engineers plan to put their quote-drafting tool on Enterprise Frontier Safeguards (EFS), in beta on Claude Platform. If prompts and responses now land in their own bucket, does anything still watch for misuse? And who looks when something turns up?

Automated safety monitoring answers the first question. It consists of automated systems that look for patterns of misuse across many requests, and no person sees the content at that step. With EFS, these systems analyze the data stored in the company's own cloud account. The second answer is the installer's own team: under EFS, your people review any findings, and Anthropic Human Review is always off. The engineers should name reviewers as part of the rollout. They can't add classifiers of their own; Anthropic's automated safety monitoring checks the traffic.